**Q: We have a bunch of Zoom Rooms, and only some are on Zoom Phone. How can I see which are and which aren't, then add the missing ones?**

Three Zoom Phone API operations cover this:

```
GET  /phone/rooms
GET  /phone/rooms/unassigned
POST /phone/rooms
```

`GET /phone/rooms` (operation ID `listZoomRooms`) lists the Zoom Rooms under a Zoom Phone license. `GET /phone/rooms/unassigned` (`listUnassignedZoomRooms`) lists the Zoom Rooms without a Zoom Phone assignment. To add a Zoom Room to Zoom Phone, send `POST /phone/rooms`, named `addZoomRoom`. The Zoom plugin's rest-api reference in anthropics/knowledge-work-plugins lists all three under the Zoom Rooms tag, relative to `https://api.zoom.us/v2`.